When the inputs to a variant-calling run are BAM or CRAM files, four CSV columns describe them: `patient`, `sample`, `bam` and `bai`.

```csv
patient,sample,bam,bai
patient1,tumor,/path/to/tumor.bam,/path/to/tumor.bam.bai
patient1,normal,/path/to/normal.bam,/path/to/normal.bam.bai
```

Starting from FASTQ files instead calls for the header `patient,sample,lane,fastq_1,fastq_2`, with one row per lane, so a tumor sample sequenced on lanes L001 and L002 takes two rows. These are the two samplesheet formats that Anthropic's Bio-Research plugin documents for nf-core/sarek version 3.7.1.